"Auto (match terminal)" is a theme option added in Claude Code 2.1.111. It matches the terminal's dark or light mode and is selected from the `/theme` command. The same version extended the `/skills` menu, which gained support for sorting by estimated token count, toggled by pressing `t`.